A developer maintaining a code-review bot asks Claude Platform's legacy usage report for a month of daily history and receives seven days. A separate monitor, meanwhile, calls the same report every five seconds.

In the legacy Admin API reports, `GET /v1/organizations/usage_report/messages` and `GET /v1/organizations/cost_report`, `limit` counts buckets, meaning time slices:

| Bucket width | Default `limit` | Maximum |
| --- | --- | --- |
| `1d` | 7 | 31 |
| `1h` | 24 | 168 |
| `1m` | 60 | 1,440 |

Seven days was simply the daily default. Setting `limit=31` fits a month, and the code should follow `next_page` while `has_more` is true. The cost report is daily, so the `1d` row is the one that applies to it.

The monitor needs to slow down: repeated polling should stay at about once a minute. Paging through a single result can go faster.